# Worked Example: Running Brand Voice With No Arguments

Suppose a marketer opens Claude Cowork with Tribe AI's Brand Voice plugin installed and types the guideline command without naming any sources:

```
/brand-voice:generate-guidelines
```

**The folder check comes first.** Before touching sources or arguments, the command requires Claude to verify that a working folder is selected. She has not chosen one, so the instructions call for Claude to stop, warn that the guidelines could not be saved to a file and would not carry over to later sessions, and wait. She could say that she wants to proceed anyway. Instead she selects a folder and re-runs the command.

**The search for sources comes next.** With an empty argument, Claude is to look first for a discovery report generated in this session. She has not run `/brand-voice:discover-brand`, so there is none. The second place is `.claude/brand-voice.local.md`, which can record where brand materials are kept, and the third is the set of connected platforms: Notion, Confluence, Google Drive, Box, SharePoint and Gong. In her case, existing materials turn up in a connected Google Drive. Had every check failed, Claude would have been told to suggest `/brand-voice:discover-brand` first.

**Synthesis produces one document.** The findings are merged into unified guidelines containing a "We Are / We Are Not" table and a tone-by-context matrix.

**Saving closes the run.** Her folder already holds guidelines from an earlier run. That file is archived first, and the new version is written to `.claude/brand-voice-guidelines.md` inside her working folder.